Omar, a construction estimator on a Claude Team plan, keeps bid documents in a folder on his laptop and has built a Claude Cowork workspace around it. At a job site he opens Claude Mobile to run a task in that workspace and finds that he can't.

His workspace is a Cowork project, a dedicated space with its own files, links, instructions, and memory. Projects are available wherever members use Cowork, with one exception that applies to him: a project tied to a local folder supports Cowork sessions on desktop only. Omar should run tasks for that project from Claude Desktop on his laptop. For work he wants to pick up on web or mobile, where Cowork is in beta on Team plans, he should use a project that isn't tied to a local folder.